An IT administrator evaluating integrations asks which kinds of records Claude could fetch once a seller installs the Claap plugin. The plugin's tool list answers her. Its retrieval tools include:

```
get_company
get_company_view
get_contact
get_contact_view
get_deal
get_deal_view
get_email
get_recording
get_recording_transcript
get_recording_view
get_recordings
get_user
```

Listing tools such as `list_admin_automations`, `list_companies` and `list_company_fields` appear alongside them. Going by the names, the Claap plugin reaches companies, contacts, deals, emails, recordings, transcripts, saved views and users. All of these requests are scoped to one Claap workspace and to the seller's own permissions, so Claude retrieves only what that seller can already see in Claap.